**I've got a big refactor running in Claude Code and I need to leave the office. What are my options for keeping it going?**

Claude Code gives you two: Remote Control and a cloud session. Either one lets you check progress and answer Claude's questions from your phone or a browser, so remote access alone won't settle the choice.

The difference is where the work runs. Under Remote Control, the session stays on your own machine and you steer it from another device. A cloud session runs on cloud infrastructure instead. That location determines which files and tools Claude can reach while you're gone, and what happens to the task when you close your laptop.